Path C2 is one of the five `geometry_path` values in the claude-for-manufacturing geometry estimate, the contract that passes a part description from `rfq-to-quote` to `quote-build`. It applies when the package contains a drawing, whether a PDF, an image or a text extract. On this path the model is generated from the drawing's dimensions, tolerances and notes, and the estimate's `origin` is either `built_from_drawing` or `hand_entered`.